**Decision guide: exceptions during an ASC 845 swap reprice in TRES Finance**

The TRES Finance plugin's `tres-asc845-swap-reprice-skill` carries the fiat value of a swap's outflow legs (assets surrendered) over to its inflow legs (assets received). Some data cannot be handled in the ordinary way, and the skill gives Claude a set response for each case.

**Is the outflow `fiatValue` null?** The fiat value is missing, so Claude skips the transaction and flags it.

**Does the outflow total come to $0?** Claude skips the transaction, because there is nothing to propagate to the inflows.

**Does a subtransaction already have a manual fiat value?** This case is not skipped. Claude flags the subtransaction but still overwrites it, and does so only after the user has confirmed the batch.

**Does a subtransaction fall in a locked period?** Claude warns the user. The user must then take three actions in order: unlock the period with `deleteLockedPeriod`, apply the changes, and lock it again with `createLockedPeriod`.

Locked periods also shape how the writes are sent. The skill directs Claude to run `setManualFiatValue`, the mutation that sets a new fiat value on an inflow subtransaction, individually for each subtransaction and not in a batch. The stated reason is to handle locked-period errors gracefully.

| Condition | Skill's response |
|---|---|
| Outflow `fiatValue` is null | Skip and flag |
| Outflow total is $0 | Skip |
| Already manually priced | Flag, then overwrite after confirmation |
| Locked period | Warn the user, who unlocks and later re-locks |